Some worksheet content differs between tiers and some must stay the same, and the math outline of Anthropic's `k12-lesson-differentiation` skill separates the two. Early finishers at Below, At and Above all see one block, drawn in with `from_shared: anchor_activity` under "If you finish early". Every student also answers the same Reflect question, supplied by `from_shared: reflect_prompt`. Material for just one tier, for example the "Go further" extension for Above students, is a tier-only add-on and stands under a heading of its own.